A pharmacy team lead repeats the same formatting routine each week and wants to save it as something Claude can reuse. Her first idea is to let Claude watch her screen while she does it once. Her organization has a HIPAA-ready Claude Enterprise plan with the HIPAA configuration applied to Claude Code (local mode) and Claude Cowork (local mode).

The screen-watching route, Record a skill in Cowork, is not available under that configuration. Creating skills in Claude and Cowork remains possible, but it requires two switches. An Owner must turn on both Skills and User-created skills in the "Policy" tab of Organization settings > Plugins & skills, and creation stays off until both are on. Creating skills is not covered under Anthropic's Business Associate Agreement (BAA), even once the Owner has enabled it.